An explicit state handle is an identifier that a Model Context Protocol (MCP) server returns from a creation tool and later accepts as a parameter on other tool calls. SEP-2567, created on 2026-03-11, presents it as the way to maintain state across tool calls once sessions are gone. For example, a server exposes `create_basket()`, which returns a `basket_id`, and then takes that value in `add_item(basket_id, ...)`. The handle replaces state that was previously scoped implicitly to the session.